A second cost change to a Claude API application should be judged against the setup that survived the first one. Comparing with the untouched baseline is right only for the opening change. In each round, re-run the eval that covers the class of traffic the change touches, then look at cost per task and pass rate side by side. A drop in cost that comes with a drop in accuracy leads to a rollback plus a written note explaining why. This is the keep-or-revert decision, made once per lever.